**A second company signs up for EFS: reuse what the first one has?**

Never. If a platform serving Claude through Amazon Bedrock already has a project and a user profile for one Enterprise Frontier Safeguards (EFS) customer, the next customer gets its own of each. On the AWS side, that means making a fresh project with the retention mode `aws_review` and noting the ID and ARN that AWS sends back. The command is `aws bedrock create-project`, shown here for a project named `example-co`:

```bash
aws bedrock create-project \
  --name example-co \
  --data-retention mode=aws_review \
  --region us-east-1
```